`DisplayName` appears on two Go SDK structs for Claude Managed Agents vaults, and it is written differently on each. On `anthropic.BetaVaultNewParams`, which creates the vault (a credential store), it is a plain string such as `"Alice"`. On `anthropic.BetaVaultCredentialNewParams`, which adds a credential to that vault, it is wrapped: `anthropic.String("Alice's Slack")`.

```go
// In anthropic.BetaVaultNewParams
DisplayName: "Alice",

// In anthropic.BetaVaultCredentialNewParams
DisplayName: anthropic.String("Alice's Slack"),
```